At an architecture studio on a Claude Team plan, Tomás keeps downloading drawings from a connected service by hand and attaching them to chats, and he can't send files from Claude back to that service.

What he's missing is file transfers with connectors, a beta feature. Connectors link Claude to outside apps and services, and on Team and Enterprise plans, moving files through them is off until an Owner or Primary Owner turns it on. Tomás has to ask one of them. Under the File transfers setting, the owner turns on "File uploads to connectors," "File downloads from connectors," or both. The two directions are separate switches, so the studio could enable only downloads if that's all it needs.